**Why would validating an MCP OAuth credential, adding an MCP server to a session, and creating new MCP sessions all start failing on the same day?**

Ask whether an organization admin turned off the MCP connector in the Claude Console. With that setting off, Claude Managed Agents (beta) fails exactly those operations: creating a session whose agent has Model Context Protocol (MCP) servers, updating a session to add an MCP server, and validating an MCP OAuth credential stored in a vault. One organization-level switch accounts for all three symptoms. If you run Managed Agents on Amazon Bedrock, this isn't the explanation, because that Console setting is not available there.